"Let's point it at a scratch bucket for now and remove it later," suggests an engineer at a theater company trying a Claude-based rehearsal-scheduling assistant. The vendor is about to attach that storage to the workspace that will carry the company's requests.

The vendor should stop and explain what is permanent. In Enterprise Frontier Safeguards (EFS) on Claude Platform, a customer can hold its own bucket in Amazon S3 or Google Cloud Storage, attached to a workspace linked to that customer alone. After a workspace uses the bucket, the vendor can't delete its storage destination.

For that reason the theater company should choose a bucket it intends to retain. Its plan needs to cover keeping the bucket, keeping its own key if it has one (a customer key is optional), and keeping Anthropic's access to both the bucket and the key.